On a GitLab-synced organization plugin marketplace (beta, Claude Team and Enterprise plans), "Sync automatically" makes every push to the project's default branch start a sync through a webhook on the GitLab project. It can be turned on or off later from the marketplace's menu. Claude creates the webhook itself when the access token has the Maintainer role on the marketplace project plus either the `api` scope (legacy token) or the Webhook: Create and Delete permission (fine-grained token). Without those, an admin adds the webhook by hand one time.